Which model a household is scored against depends on where its drift target came from. If an assigned or advisor-selected model served as the target in the Step 2 drift analysis, that exact model is used again for the Step 3 mapping, with no swap. If the household has its own investment policy statement (IPS), a model pulled from the model-research platform serves the mapping only and does not become the target by default. Both conditions are written into portfolio-rebalance-review, a skill in the Claude for Financial Advisors plugin published by Anthropic.